**Finding the cause when a custom `/steward` doesn't load**

When Claude Code reports that a custom `/steward` isn't loaded, the culprit is some other skill or command named `steward`, and not the repository's steward instructions file. Those instructions are read by PR Steward and by the watch, which is Claude's continued work on a pull request after `/ship` or `/steward`. For that reason, don't change the file while fixing the name clash. It lives at `.claude/skills/steward/SKILL.md`.